Twenty Claude models can have consecutive requests compared to find where a cached prompt prefix changed. The Haiku models are `claude-haiku-4-5-20251001` and `claude-haiku-5-5`. The Sonnet models are `claude-sonnet-4-6`, `claude-sonnet-5`, `claude-sonnet-5-5` and `claude-sonnet-5-6`. Opus is covered by `claude-opus-4-5-20251101`, `claude-opus-4-6`, `claude-opus-4-7`, `claude-opus-4-8`, `claude-opus-5`, `claude-opus-5-5` and `claude-opus-5-6`. The rest are `claude-mythos-preview`, `claude-mythos-5`, `claude-mythos-5-1`, `claude-mythos-5-2`, `claude-fable-5`, `claude-fable-5-1` and `claude-fable-5-2`. These are the supported models for Claude API cache diagnostics.